Hamid, a real estate agent, is used to opening a fresh conversation every time he needs help, then pasting in a paragraph about which listing and which buyer he means. By Wednesday he has lost track of where Monday's discussion went.

Claude Duet (research preview), a proactive agent you message like a coworker, handles this differently. Its phone app has a Chat tab at the bottom of the screen, and that tab keeps your main thread in one place. Because the thread is continuous, Claude Duet picks up where you left off.

Hamid opens Chat and types or records a voice message. A quick question and a weeklong project both begin there. Claude Duet's own messages, such as the morning brief on his email and calendar, arrive in the same main thread, so his follow-up on Wednesday continues the conversation from Monday.